**When DirectoryAdded does not fire**

`DirectoryAdded`, the Claude Code hook event for working directories added mid-session through `/add-dir` or the SDK's `register_repo_root` control request, is skipped in three cases:

* The directory was passed with the `--add-dir` startup flag. The `SessionStart` event covers those directories.
* The directory was added on the Workspace tab of `/permissions`.
* The directory is already a working directory, or it sits inside one.

In each of these situations a handler registered for the event doesn't run.